A solo founder has several stored credentials for different MCP servers and has lost track of which server one bearer credential belongs to. She wants to know what Terraform can tell her about it.

The Anthropic Terraform provider (public beta) includes the `anthropic_beta_vault_credential` data source, which reads a credential stored in a vault given its `vault_id` and `credential_id`. Within the credential's authentication configuration, `auth.static_bearer` exposes a single read-only attribute: `mcp_server_url`, a String marked Sensitive, which is the URL of the MCP server the credential authenticates against.

```hcl
data.anthropic_beta_vault_credential.tools.auth.static_bearer.mcp_server_url
```

That URL is the only attribute in the block. `static_bearer` has no attribute for the token, and it has neither the `expires_at` nor the `refresh` attribute that appears under `auth.mcp_oauth`.